**One tool behind our MCP connector is very slow. Can it be made async, and what else is off limits?**

It can't. On the Claude API, an async call is one that your application answers with `status: "running"` and finishes later, and only custom tools that the request defines qualify. The excluded calls are:

- Calls to a server tool or to a tool of the MCP connector
- Calls to an Anthropic-schema client tool, such as bash, text editor, memory, or computer use
- Calls to the wait tool
- Calls that Claude's code made through programmatic tool calling
- Calls whose tool the request no longer defines
- Calls whose result has `tool_reference` blocks

For the last kind, send those blocks in one final result, as the call's first result, once the tool has finished.